A freelance grant writer named Tomás notices that Claude sometimes recalls details from earlier conversations without being told to. He wonders whether he can rely on that and skip any setup for his Claude Cowork tasks.

What he is seeing is Claude's memory. When memory is turned on, Claude remembers things from conversations on its own, and that memory also applies in Cowork tasks when those tasks run remotely. Both conditions matter: memory must be on, and the task must run remotely. This automatic memory is not the context that reliably carries from task to task. For that, Tomás should set things up deliberately. Global instructions, a brief written in Settings, apply to every Cowork session. A project, which is a workspace for one stream of work such as a single funder, lets Claude build memory from the conversations he has inside it.